# Worked example: why Priya's prototype got no end-of-turn review

Priya has the security-guidance plugin installed at user scope in Claude Code. The plugin makes Claude check its own edits for vulnerabilities such as injection and unsafe deserialization. She creates a scratch folder, asks Claude to write a small web handler there, and expects the end-of-turn review, a model-backed look at the diff after each turn that changes files. Nothing arrives.

She begins with `~/.claude/security/log.txt`, where the plugin keeps its runtime diagnostics and where any search for missing reviews should start. Then she goes through the three common reasons that a review layer skips.

1. **Does the session have credentials?** If it had no Anthropic authentication and no third-party provider set up, the model-backed reviews would all be skipped and the per-edit pattern check would be the only layer running. Priya's session is authenticated with Anthropic, so this does not apply.
2. **Is there a `security-patterns.yaml` rule file that cannot load?** The plugin ignores that file when PyYAML cannot be imported. She never created one, so this is not the cause either.
3. **Is the folder a git repository?** It is not. The end-of-turn review and the commit review each require git state, and outside a repository both skip silently. The per-edit pattern check was unaffected, since it works in any directory.

Priya moves the handler into her team's existing git repository and continues the work from a session started there, which gives the two diff-based reviews the git state they need.